**Pausing a deployment counts as an update, surely?**

*I expected `deployments.update` to cover pause, resume and manual runs on Claude Models on Google Cloud (Anthropic managed), since they change state. Am I wrong?*

You are. Each of those three actions has a dedicated IAM permission:

| Action | Route | Permission |
| --- | --- | --- |
| Run | `POST /v1/deployments/{deployment_id}/run` | `deployments.run` |
| Pause | `POST /v1/deployments/{deployment_id}/pause` | `deployments.pause` |
| Unpause | `POST /v1/deployments/{deployment_id}/unpause` | `deployments.unpause` |

The only route that `deployments.update` authorizes is `POST /v1/deployments/{deployment_id}`. Pausing and unpausing are also distinct from each other, so holding one doesn't grant the other. `roles/claude.user` and `roles/claude.admin` include all of them, while `roles/claude.viewer` includes none.